**I'd love to show users a diff whenever Claude changes a file in code execution. Do I compute it myself?**

For `str_replace` edits, the Claude API supplies it. The code execution tool's file sub-tool, `text_editor_code_execution`, returns a distinct result type for each command, and the edit result has a `lines` array of diff lines prefixed with `-` and `+`:

```json
{
  "type": "text_editor_code_execution_str_replace_result",
  "old_start": 3,
  "old_lines": 1,
  "new_start": 3,
  "new_lines": 1,
  "lines": ["-  \"debug\": true", "+  \"debug\": false"]
}
```

The other two results have different fields. `text_editor_code_execution_create_result` holds `is_file_update`, which says whether the file already existed, and has no diff lines. `text_editor_code_execution_view_result` holds `file_type`, `content`, `num_lines`, `start_line`, and `total_lines`. Check the result's `type` before reading any of these fields.